Maintenance tickets at an apartment-management company get a priority label from Claude Sonnet 4.6. The developer turned the randomness down so that similar tickets would be labeled alike, and now plans a move to Claude API version `2026-10-21`.

That lowered `temperature` cannot come along. Version `2026-10-21` removes the parameter, and a request that sends it returns a 400 error. Without it, the request samples at the default `temperature` of 1.0, so on Claude Sonnet 4.6 the added consistency is lost. No other setting replaces it.

Two choices remain. The developer can stop sending `temperature` and test whether the labels are still acceptable with default sampling. Or this particular request can stay on the older version by continuing to send `anthropic-version: 2023-06-01`, which is also what SDK versions from before the upgrade send with every request.